**Reading every page of an organization's telemetry destinations**

To collect all telemetry destinations when they span more than one page, a client of the Claude API loops over responses with a cursor. It starts with a request that carries no cursor, takes the cursor string from the response, and sends it back unchanged in the following request. The loop stops when the response's cursor is null, which marks the final page. On the beta endpoint `GET /v1/organizations/telemetry_destinations`, the response field is `next_page` and the query parameter that receives it is `page`.